Hana builds a Model Context Protocol (MCP) server for a public library's room bookings. Staff sometimes know a room's identifier and sometimes only its name, so she has been maintaining two nearly identical lookup tools.

One tool is enough under MCP proposal SEP-2106 (created 2026-01-06, status Final). It lets `inputSchema`, the JSON Schema for a tool's arguments, combine the composition keyword `oneOf` with the still-required `type: "object"`, so the tool accepts either an ID-based or a name-based lookup:

```json
{
  "type": "object",
  "oneOf": [
    { "properties": { "id": { "type": "string" } }, "required": ["id"] },
    { "properties": { "name": { "type": "string" } }, "required": ["name"] }
  ]
}
```

This common API design was unsupported earlier, when `inputSchema` allowed only `type`, `properties` and `required`. Hana merges her two tools using this schema. Since SEP-2106 preserves the design as accepted, she relies on the current MCP specification and changelog for authoritative requirements.